**Q: Can software alone, with no Anthropic employee involved, cause anything to appear in Access Transparency?**

Yes, exactly one event type: `cmek_preserve`. Anthropic writes it to your Compliance API Activity Feed when it preserves specific content beyond the standard retention window, which happens in rare cases. Preservation ordinarily follows human review, but the event is written whether a human reviewer or an automated safety pipeline started it, because it records that the content's retention state changed. The other type, `anthropic_access`, records human views only. To list preservation events:

```bash
curl --fail-with-body -sS -G \
  "https://api.anthropic.com/v1/compliance/activities" \
  --data-urlencode "activity_types[]=cmek_preserve" \
  --data-urlencode "limit=50" \
  -H "x-api-key: $ANTHROPIC_COMPLIANCE_ACCESS_KEY" \
  -H "anthropic-version: 2026-10-21"
```

In these events, `accessed_at` records when the content was preserved.